**Q: What should the exit conditions of a resume loop look like in Python?**

With Resumable Messages (beta), the loop needs two exits. The first is a response whose `stop_details` holds no `available` resumption token. The second is a limit that you choose, because one turn can pause many times and the API bills every request that it serves. This Python SDK example, which uses no tools, caps the request count:

```python
client = anthropic.Anthropic()
user = {"role": "user", "content": "Write a 20,000-word guide to database replication."}
blocks, resumption = [], {"type": "enabled"}

for _ in range(8):  # your own limit
    messages = [user]
    if blocks:
        messages.append({"role": "assistant", "content": blocks})
    with client.beta.messages.stream(
        model="claude-opus-5-6",
        max_tokens=32768,
        messages=messages,
        resumption=resumption,
        betas=["resumption-2026-10-08"],
    ) as stream:
        response = stream.get_final_message()
    info = getattr(response.stop_details, "resumption", None)
    if not info or info.type != "available":
        break
    blocks.extend(response.content)
    resumption = {"type": "enabled", "token": info.token}
```

Afterward, check `response.stop_reason` to decide the next step.